**Q: If a Zoom preview frame reaches my WPF handler on the wrong thread, the usual pattern just discards it, doesn't it?**

It doesn't discard the frame for that reason. In the Zoom plugin's UI Integration Guide for Zoom Video SDK Windows (Anthropic's knowledge-work-plugins repository), the `OnPreviewVideoReceived` handler in `MainWindow.xaml.cs` re-dispatches itself with `Dispatcher.BeginInvoke` and returns when `Dispatcher.CheckAccess()` is false. Once on the UI thread, it applies frame throttling and then sets `SelfVideoImage.Source`, on a WPF `Image` control, if the frame is not null.

```csharp
private void OnPreviewVideoReceived(object sender, VideoFrameEventArgs e) {
    if (!Dispatcher.CheckAccess()) {
        Dispatcher.BeginInvoke(new Action<object, VideoFrameEventArgs>(OnPreviewVideoReceived), sender, e);
        return;
    }

    // Frame throttling (~30fps)
    if (DateTime.Now - _lastPreviewVideoUpdate < _videoUpdateInterval) return;
    _lastPreviewVideoUpdate = DateTime.Now;

    if (e.Frame != null) {
        SelfVideoImage.Source = e.Frame;  // WPF Image control
    }
}
```